A developer extends a Bundle's repository list through the Claude Tag API (a beta for Claude Enterprise organizations only) and gets a `400`. The message is "an entry names nothing that Claude's GitHub App reaches in a GitHub organization connected in claude.ai; `details.repositories` lists each one". The cause is one or more added entries, meaning entries that are absent from the same list in a current read. The error code that goes with this message is `repository_not_available`.